**Naming advice from the plugin-structure skill**

Anthropic's plugin-structure skill gives three naming principles for Claude Code plugins: consistency, clarity and length. Consistency means that a `test-runner` command pairs with an agent named `test-runner-agent`. Clarity favors descriptive names like `code-quality-checker.md` over `utils/`, `misc.md` or `temp.sh`. On length, commands run to 2-3 words (`review-pr`, `run-ci`), agent names describe the role clearly (`code-reviewer`), and skill names are topic-focused (`error-handling`).